**Who picks the ID on a batched request?**

*So I'm turning some support tickets into a Claude message batch with the PHP SDK, and I figured the API would number each request for me and I'd just pass a model and messages. Is that right?*

You choose the ID yourself. Every request in a message batch has two parts: your label under `customID`, such as `'req-1'`, and a `params` array with the message settings.

```php
$request = [
    'customID' => 'req-1',
    'params' => [
        'model' => 'claude-opus-5-6',
        'maxTokens' => 1024,
        'messages' => [...],
    ],
];
```

A ticket-based label like `'ticket-42'` fits your case, since results arrive in any order and you match them on `$entry->customID`. The key may also be spelled `custom_id`. Avoid `customId`, which is sent unchanged and leaves the request with no `custom_id`.